**Q: I'm writing my first custom skill for Claude. How long should the main instructions file be? Mine keeps growing because I want to cover everything.**

The main file is SKILL.md, and the Claude Cookbook asks for it to be comprehensive yet concise. Its recommended directory structure gives a concrete target: keep SKILL.md under 5,000 tokens.

If yours is heading past that, move material out of it. The same layout has a place for additional documentation in a `REFERENCE.md` file next to SKILL.md, and for code in a `scripts/` folder of modular Python or JS files. A file that keeps growing may also be covering more than one area of expertise, in which case the Cookbook's single-responsibility principle points toward splitting it into separate skills.